**Adspirer Retail Media Ads: An Agent That Works Under Approval**

Adspirer Retail Media Ads is a plugin listed on the Claude marketplace at claude.com. It serves as a retail media agent, meaning software that runs advertising campaigns on retailers' ad platforms, and it covers two of them: Amazon Ads (also called Amazon Advertising) and Walmart Connect. Its listing presents it as an AI performance marketer for retail advertising that works like a member of the user's team.

The plugin plans campaigns, launches them and optimizes them, and it holds full campaign read and write access. That access comes with a condition. According to the listing, every change that affects spend needs the user's approval.

Responsibility is therefore split. The user sets the strategy and approves the moves, while the agent carries out the campaign work. New campaigns start in a paused state, which is the listing's reason for saying that nothing goes live without the user.

Campaign creation happens through conversation rather than dashboards. The user states an objective, and the plugin turns it into campaigns in three ad formats: Sponsored Products, Sponsored Brands and Sponsored Display. The listing's own example of such an objective is "grow units sold while holding ACoS under 20%", where ACoS stands for advertising cost of sales. Once the campaigns exist, Adspirer Retail Media Ads continues to optimize them, again with the user's sign-off.